**How to start: four measurements from Michael Moore's defender projects**

In "Seven security projects for defenders to start now" (December 18, 2026), Anthropic Cybersecurity Lead Michael Moore gives every project a first step that a team can take immediately. For the first four projects, that step measures where the organization stands today.

**Project 1: Build observability that agents can use.** Write down the 10 questions you would need answered in the first hour of an incident, then time how long each one takes today. Moore's examples include "What did this identity touch in the last 30 days?" and "Which hosts talked to this address?"

**Project 2: Build an evergreen estate map.** The estate map is a complete, current map of your assets. Pull 10 hosts, services or cloud accounts from last week's alerts and look each up in your asset inventory. Count how many are listed, how many have a current owner, how many describe the asset's function and how many show what they connect to.

**Project 3: Design infrastructure for resilience and flexibility.** Choose one critical service and find out how long a rebuild from scratch takes. The test has a condition: you may not use your production identity provider or any credential that an intruder could hold. Moore's premise is that some attacks will get through, so the aim is to limit how far an intruder can go and how long recovery takes.

**Project 4: Shorten vulnerability and patch timelines.** Take your last 20 critical vulnerabilities and map where the time went between disclosure and a verified fix in production. Keep two kinds of time apart: the hours spent working, and the days spent waiting for an owner, an approval, a test environment or a maintenance window.